A browser-based coding assistant should show a file appearing in the editor while Claude writes it. At present, the developer plays a fake typing animation after the full contents finally land. The Claude API can deliver the real thing on streamed requests through eager input streaming.

Normally the API holds back each tool-input parameter until it has been fully generated and validated. Setting `eager_input_streaming: true` on a tool turns off that buffering for that tool. Fragments then stream as they are generated, the first fragment arrives immediately, and the fragments are longer.

```json
{
  "name": "write_file",
  "description": "Write text to a file",
  "eager_input_streaming": true,
  "input_schema": {
    "type": "object",
    "properties": {
      "path": {"type": "string"},
      "contents": {"type": "string", "description": "Full file contents"}
    },
    "required": ["path", "contents"]
  }
}
```

The validation guarantee changes too, so the editor should validate the parsed input against the schema before running the tool.